**Q: Confused about Google Cloud. There's an "Anthropic managed" and a "Google managed" Claude offering. We're on Google managed and want domain allowlists for web search. What do we get?**

On Claude Models on Google Cloud (Google managed), you get web domain restrictions through the Messages API, where they are Available for all models. Set `allowed_domains` (only these hosts are reachable) or `blocked_domains` (these hosts are never reachable) on the `web_search` or `web_fetch` tool in your request.

Managed Agents support for the feature is not listed for the Google managed offering. Microsoft Foundry is in the same position: Messages API only, Available, all models. The Anthropic managed Google Cloud offering differs, since it also lists Managed Agents support, in Beta.